Tomás administers a manufacturer's self-hosted code server and wants Claude to work with it instead of the public GitHub site.

The GitHub entry in `managedMcpServers` for Claude Desktop on 3P (third-party) has a `host` string for this. It stays blank for github.com. For GitHub Enterprise Server, it holds the instance's base URL.

His instance listens on a custom port, which adds a condition: a `host` that includes a port requires a `clientId`, so relying on people's GitHub CLI sign-in is not an option. The `clientId` is a GitHub OAuth app client ID, and device flow must be enabled on that app.

```json
{
  "name": "github",
  "server": "github",
  "host": "https://github.example.com:8443",
  "clientId": "<oauth-app-client-id>"
}
```